**We added a service account to a workspace last month as a developer. What happens if our provisioning script adds it again, this time with a different role?**

The role is overwritten. When a service account is already an explicit member of a workspace, calling the Claude API's beta endpoint `POST /v1/organizations/workspaces/{workspace_id}/service_accounts` for it replaces the existing `workspace_role` with whatever value the new request carries.

In your case, an account holding `"workspace_developer"` that is posted again with `"workspace_user"` ends up as `"workspace_user"`. This means the same call can change a role on purpose, and it also means a rerun script with a different value changes it by accident, so check what your script sends. The request needs an OAuth access token with the `org:admin` scope; Admin API keys are not accepted.